# Troubleshooting: Amazon Bedrock refuses a Claude request

Two causes of refused calls on the `bedrock-runtime` endpoint are the form of the model ID and, for Claude Opus 5.6, the data retention setting.

## Symptom: HTTP 400 that mentions on-demand throughput

```text
Invocation of model ID anthropic.claude-opus-5 with on-demand throughput isn’t supported. Retry your request with the ID or ARN of an inference profile that contains this model.
```

**Cause.** The request named only the base model ID, here the one for Claude Opus 5. Most AWS regions fail such a request.

**Fix.** Send an inference profile ID, which is the base ID with a routing prefix and a period in front, such as `us.anthropic.claude-opus-5`. The profile's full ARN is accepted as well:

```text
arn:aws:bedrock:{region}:{account-id}:inference-profile/{inference-profile-id}
```

**If the bare ID worked somewhere else.** Some regions may accept a base model ID alone, and AWS's Anthropic model cards can show which ones. The cards also list each inference profile ID with the regions where it works. Because AWS adds prefixes during a model's life, the cards can differ from the model table that Anthropic publishes.

## Symptom: requests to Claude Opus 5.6 are rejected

**Cause.** Check whether two conditions hold together: Bedrock data retention is turned off, and the account has no confirmation for zero data retention. Bedrock rejects Claude Opus 5.6 requests in that state.

**Fix.** Turn on 30-day retention. The instructions are on the Claude Opus 5.6 card in AWS's collection of Anthropic model cards.